A student who wants to know how to remain the decision-maker when working with AI, and how to build a personal commitment to responsible AI use, can find both topics in a single Claude Academy lesson. They are taught together in the fifth lesson of the AI Fluency for Students course, which carries the title "Being the human in the loop."